`no severity line` is the error text this GitHub CLI command prints when a `Claude Code Review` check run, from Claude's managed Code Review service, lacks the first-line HTML comment that holds its JSON finding counts:

```bash
gh api repos/OWNER/REPO/check-runs/CHECK_RUN_ID --jq '
  (.output.text | split("\n") | first
 | scan("^<!-- code-review-severity: (.*) -->$")[0] | fromjson)?
  // error("no severity line")'
```

In that case no counts are printed and the command exits with a non-zero status. A CI script should interpret the error as no verdict rather than as zero findings.